**Claude Desktop on AWS, Google Cloud, and Microsoft Foundry**

The full Claude Desktop app became available in beta on AWS, Google Cloud, and Microsoft Foundry, as Anthropic announced in its changelog on June 22, 2026. Organizations that use Claude Desktop through one of those three providers gained chat alongside Claude Cowork and Claude Code. All three are delivered in a single desktop app. The changelog entry lists the surface as Desktop, the department as IT and admins, and the account type as API.